A game developer named Tomasz notices a pattern in Claude Code. Each side errand, such as tracing why a texture loader logs a warning, leaves a long trail of intermediate material in the conversation. By the time he returns to the inventory feature that he actually set out to build, the thread is cluttered with details he no longer needs.

Delegating those errands to subagents addresses the clutter. In Claude Code, a subagent is an isolated assistant that carries out a delegated task in its own context window, separate from the main one that holds Tomasz's conversation. It returns just the information needed from the task. The texture investigation stays on the subagent's side, so his main context window stays clean and the conversation remains focused on the inventory feature.